A warehouse operations lead keeps describing the returns process in long chat messages, and her colleagues keep asking for a picture that they can change themselves. A static image would go out of date the first time a step moved.

Lucid, a plugin listed in the Claude marketplace at claude.com/marketplace/plugins/lucid, addresses this. According to its listing, the plugin creates diagrams, flowcharts, process maps and whiteboards that a team can edit in Lucidchart and Lucidspark. Because the output is editable in those two products, her colleagues can revise the returns map themselves.

To get it, she opens the listing page and selects "Add to Claude", which opens in a new tab. She can then ask for a process map of the returns steps.